# Reply to a teammate: "We're on Foundry, so can I use Claude Mythos 5.1 with compaction?"

Hi Lena,

The answer turns on which Microsoft Foundry we mean, because there are two hosting options and they support different models for compaction and preserved thinking. That's the Messages API feature where the API summarizes older messages into a compaction block, and thinking blocks in the turns we keep after it can stay valid.

Our trip-planning bot runs on Microsoft Foundry (hosted on Azure). That option lists four models for the feature:

- Claude Opus 5.5
- Claude Sonnet 5.6
- Claude Sonnet 5.5
- Claude Haiku 5.5

No Claude Mythos model is there, and no Claude Fable model either, so Claude Mythos 5.1 isn't a listed choice where we are now.

Microsoft Foundry (hosted on Anthropic) is where you'd find it. Compared with our option, it has five extra models: Claude Mythos 5.2 and Claude Mythos 5.1, Claude Fable 5.2 and Claude Fable 5.1, and Claude Opus 5.6. That last one is easy to miss, since Claude Sonnet 5.6 is on the Azure-hosted list and Claude Opus 5.6 is not.

You also asked why the requests carry `compact-2026-09-04`. It's a beta header, and this feature requires it. Beta headers are how developers get access to experimental features and new model capabilities that haven't yet become part of the standard API. Switching hosting wouldn't change that, because compaction and preserved thinking is in beta under both options.

So there are two routes: prototype on one of the four Azure-hosted models, or set up the Anthropic-hosted option if the experiment needs Claude Mythos 5.1.

Dana